The `--model` option on the sweep of the contracts skill (Contract Reasoning), part of Anthropic's experimental Claude for Healthcare plugin, overrides the model used for the reading passes that extract findings from each contract. The skill's README advises defaulting to the strongest model available for extraction. It adds that the citation gate does not change with the choice: a quote that isn't in the document is refused, whatever wrote it.